**Timing of the Claude Team upgrade refund**

The Team upgrade refund is the prorated amount returned for the unused part of a billing period when you move from Claude Pro, Max, or Ultra to a Team plan. It is issued about 24 hours after your Team payment goes through. Depending on your bank, several more business days can pass before it appears on your statement. Google Play purchases don't have this wait, but the refund can still take a few days to appear.